An architect at an electric utility has spent ten minutes clicking through the Claude Console in search of a "start evaluation" button. Her company is considering the Claude API for summarizing field-crew maintenance reports across all its service regions, and management wants a test period before committing.

She won't find the button, since the Claude API has no self-serve trial. It also has no free tier, and a new account carries no free credits. A company evaluating the Claude API for enterprise use can instead contact Anthropic's sales team about a trial, at claude.com/contact-sales. If she wants to experiment before that conversation takes place, she can buy credits on the Console's Billing page, `platform.claude.com/spending/billing`, starting from $5 USD, or claim the monthly API credits in a Claude Max, Ultra, or Team plan if she has one.